"Reference: Custom Tool Loop" is the pattern, given for Python and TypeScript, from which to build your own Claude Managed Agents custom tool client when real users depend on it and the SDK's session tool runner doesn't fit. Start from it in three cases: calls need approval (`auto` or `always_ask` permission policies), calls last longer than the runner allows (325 seconds, adjustable in Go with `ToolTimeout`), or the client is written in a language other than Python, TypeScript or Go. If no call needs approval, the runner is the choice. Sessions that start workflow runs use "A loop that follows runs".